**Can an `ant apply` file reference something that has no file in my repo?**

*I assumed every reference had to be a relative path, but one skill I need isn't managed by my project.*

Paths are only for resources that your files manage. `ant apply` is the `ant` CLI command that creates and updates Claude API resources from files, and for a resource outside those files you put its ID where the path would go: `agent_...` for an agent, `skill_...` for a skill. Any other value goes to the API exactly as you wrote it. This agent frontmatter mixes a path with such a pass-through object:

```yaml
skills:
  - ../skills/pr-summary
  - {type: anthropic, skill_id: xlsx}
```

The first entry resolves to the managed skill, and the second is sent unchanged.